**MIT or Apache?**

Two volunteers on an open-source note-taking app disagree over the credits screen. Ingrid remembers the Java library they use for calling Claude as MIT-licensed, while Rafael is sure he read "Apache" when he looked at it last week.

Both memories have a basis. The Anthropic SDK for Java, which provides access to the Claude API from Java applications, is licensed under the Apache License, Version 2.0. The project changed to that license from the MIT License, and two things remain under the MIT License:

- Versions of the SDK released before the change.
- Third-party contributions merged before the change.

For the credits entry on `com.anthropic:anthropic-java`, the volunteers first check whether the version they depend on was released before or after the change. Even for a later version, third-party contributions merged before the change stay under the MIT License.